**Decision guide: what happens when `/regulatory-legal:cold-start-interview` runs**

The `cold-start-interview` skill sets up the `regulatory-legal` plugin from anthropics/claude-for-legal. It is intended for a fresh install, for reconfiguring with `--redo`, and for re-checking which connectors respond with `--check-integrations`. What it tells Claude to do depends on what it finds.

**What state is the configuration in?** The skill has Claude read `~/.claude/plugins/config/claude-for-legal/regulatory-legal/CLAUDE.md`.

| State of the file | Instructed action |
|---|---|
| It does not exist | Start the interview |
| It contains `<!-- SETUP PAUSED AT: -->` | Greet the user and offer to resume from that section |
| It has `[PLACEHOLDER]` markers but no pause comment | Offer to start fresh or resume where the placeholders begin |
| It is populated, with no placeholders or pause comment | Skip setup unless `--redo` is given |

**Is there a configuration in the old location?** A populated CLAUDE.md, one without `[PLACEHOLDER]` markers, may sit at the old cache path `~/.claude/plugins/cache/claude-for-legal/regulatory-legal/*/CLAUDE.md`. If it is there and not at the config path, Claude is to copy it to the config path and tell the user what was migrated.

**Where is the working directory?** If it is the user's home directory, the install scope check is skipped silently. If it is inside a project, Claude warns once that the plugin may be project-scoped and so able to read files only in that directory. The user then confirms one of two choices: continue with project scope and move files into the folder, or pause to reinstall user-scoped as QUICKSTART.md describes.